A training company's operations lead wants sign-ups from her website to flow into Zoom webinars. Her tool must add people, look one up, list everyone and remove cancellations, and she has to tell her developer which permissions to request.

The Zoom plugin in Anthropic's knowledge-work-plugins repository lists them in its granular-scopes reference, `skills/oauth/references/granular-scopes.md`, which pairs each Zoom API endpoint with its granular OAuth scopes (per-endpoint permission strings). According to that reference, the registrant endpoints use:

- Add a webinar registrant: `webinar:write:registrant`
- Get a webinar registrant: `webinar:read:registrant`
- List webinar registrants: `webinar:read:list_registrants`
- Delete a webinar registrant: `webinar:delete:registrant`

Each one also has `:admin` and `:master` variants, such as `webinar:write:registrant:admin`. Fetching one person and listing everyone are separate scopes, so her request names both read scopes along with the write and delete ones.